Two testers at a game studio on the Team plan want Claude to click through desktop apps for them. Mei works on a Mac and prefers the command line, while Daniel uses a Windows PC. They need to know where each of them should start.

Computer use in Claude Code, the beta that lets a user direct Claude to click and type in approved desktop apps, works from two places according to Anthropic's changelog entry of December 4, 2026. The first is the Code tab in Claude Desktop, on both Mac and Windows. The second is the terminal, meaning the command-line interface (CLI), on Mac. Mei can choose between the terminal and the Code tab. Daniel opens Claude Desktop and uses the Code tab, because Anthropic lists the terminal option for Mac and lists Windows under Claude Desktop.